# Admin or Developer: choosing a role at Claude Console sign-in (Claude Platform on AWS)

Signing in to the Claude Console from the AWS Console means picking one of two roles. Decide by the task you came to do.

**Pick Developer to read numbers.** This role gives read access to usage, cost, and rate limit information.

**Pick Admin to change settings or open restricted pages.** It grants every Console page and setting available for Claude Platform on AWS. These tasks require it:

| Task | Where in the Claude Console |
| --- | --- |
| Create, rename, or archive a workspace | **Workspaces** page |
| Read per-request metadata (time, model, workspace, token counts, status, but no prompts or responses) | **Logs** page |
| Set monthly spend limits for the organization and its workspaces | **Spend limits** page |
| Ask for higher rate limits | **Rate limits** page |
| Register an AWS KMS key | **Encryption keys** section of the Data retention page, visible while **Organization** is selected in the top dropdown menu |
| Turn on the Compliance API | **Compliance** page |
| Open the **HIPAA compliance** card (organizations with an active private offer) | Data retention page |

The Data retention page is at `platform.claude.com/data-controls/retention`.

**Skip the Claude Console when another route fits.** Workspaces can also be created, renamed, and archived from the AWS Console **Workspaces** page or with the Admin API workspace endpoints. Invoicing belongs to AWS Marketplace.

**Check IAM if a role seems too narrow.** For pages such as **Workspaces**, **Agents**, and **Credential vaults**, what Admin or Developer can view and manage depends on the IAM policies of the principal that signed in.